Weekly cash summaries, burn rate alerts and board-ready reports are finance jobs that come around repeatedly. A listing in the Claude plugin marketplace offers these three as examples of recurring tasks that a user can configure Claude to automate. That listing belongs to Digits, the plugin for tracking and analyzing finances that feeds a user's Digits financials to Claude.